Local conversation storage in Claude Cowork means that history from local sessions, where Claude's work runs on the user's computer, is kept on that computer. Anthropic's standard data retention policies don't apply to this data, and admins cannot centrally manage or delete it. Sessions in the cloud, which run on Anthropic's infrastructure, work differently: their sessions and files are saved to the member's Claude account. Both behaviors hold on Team and Enterprise plans where Chat and Cowork are separate options.